After months of trial and error, the operations lead at a chain of bicycle shops has settled on a good way to prepare the monthly sales review. The trouble is that five store managers each do it a little differently, some starting in a spreadsheet and others in email.

Claude for Microsoft 365, Anthropic's product that puts Claude inside Microsoft's apps, can turn workflows into Skills. A skill here is a process that has been saved so that it can be used again. Anthropic's guidance on timing is short: "When a process is right, save it as a skill." The team can then use it the same way in all four apps, which are Excel, PowerPoint, Word, and Outlook. The operations lead would save her review process as a skill, and the managers could use it in whichever of the four they work in.